**Deployment (Managed Agents)**

A deployment, in the beta Managed Agents part of the Claude API, is a configured instance of an agent. It binds the agent to everything needed to run autonomously: an environment, credentials, initial events and a schedule. The schedule is the optional item in that list. The API represents a deployment as a `BetaManagedAgentsDeployment` object, which is what the Unpause Deployment endpoint returns.